`SUMMARIZED`, a value of `ThinkingConfigAdaptive.Display` in the Claude API Java SDK, is the opt-in that fills thinking blocks with text. The display default is omitted on Fable 5/5.1/5.2, Mythos 5/5.1/5.2, Opus 4.7+ and Sonnet 5+, so without the opt-in `t.thinking()` returns empty text on those models.

```java
.thinking(ThinkingConfigAdaptive.builder()
    .display(ThinkingConfigAdaptive.Display.SUMMARIZED)
    .build())

// reading each ContentBlock of the response:
block.thinking().ifPresent(t -> System.out.println(t.thinking()));
```